**Can a Claude Code hook call a tool on one of my MCP servers?**

*I already have an MCP server set up with a useful tool. I'd like it to run automatically on certain events without waiting for Claude to pick it. Possible?*

It is. Define a hook handler with `"type": "mcp_tool"`, and Claude Code calls the tool whenever the event fires and the matcher matches. On top of the fields shared by all hook types, such as `timeout`, two fields are required: `server`, the name of an MCP server you have configured, and `tool`, the name of the tool to call on it. Two more are optional: `input` supplies the tool's arguments, and `onFailure` takes `"continue"` or `"block"`.

```json
{
  "type": "mcp_tool",
  "server": "my_server",
  "tool": "security_scan"
}
```